`domain_not_allowed` is an HTTP 400 error code from the Claude Messages API (`POST /v1/messages`) that concerns the web search and web fetch tools. It means a tool's `allowed_domains` list includes a domain that these tools aren't allowed to use for the request. The error's `domains` field lists the offending entries. Remove them from `allowed_domains`, then retry.